Someone maintaining a team's build pipeline has inherited a containerized Zoom bot written in C++, and he needs to know where the code lands in the image, how it compiles and what runs at startup. The Ubuntu Dockerfile in the Meeting SDK Linux reference of the partner-built Zoom plugin (anthropics/knowledge-work-plugins) covers all three with these instructions:

```dockerfile
WORKDIR /app

# Copy project files
COPY . .

# Build
RUN cd demo && cmake -B build && cd build && make

CMD ["./demo/bin/meetingSDKDemo"]
```

The project is copied into `/app`. The build step enters the `demo` folder, has CMake generate a `build` directory, and runs `make` there. The container then starts `./demo/bin/meetingSDKDemo`. That path matches the reference's CMake template, which names the executable `meetingSDKDemo` and sends runtime output to the `bin` directory. In the full Dockerfile, a step that writes the audio config sits between the build and `CMD`.